**Lifetime and reach of a device token**

*I'm reviewing our iOS architecture. I assumed the credential a device gets through App Attest is basically a full API key under another name. True?*

It is much narrower. When an app authenticates with `.appAttest` in Claude for Foundation Models, the beta Swift package for Apple's OS 27 betas, Anthropic issues an access token with three limits. It expires after 1 hour. It is scoped to a single workspace, the one chosen for the app integration (your app's registration in the Claude Console). And it authorizes exactly two operations, sending messages and counting tokens.

The 1-hour lifetime adds no work for the app, because the package requests a new token whenever the current one expires.